**Questions and Answers: Supporting Below-Level Students in Science**

These answers describe the science reference used by Anthropic's `k12-lesson-differentiation` skill, part of the anthropics/k12-teacher-skills repository.

*Does the skill remove difficulty for students working below level?*
No. Rule R4 aims to keep productive struggle through sensemaking in place. Scaffolds help students through the inquiry instead of around it, and these students are never steered away from the investigation.

*What help can they receive with thinking and writing?*
Guiding questions can lead from observation to connection to meaning: "What changed? What stayed the same? What do you think caused that?" For CER (claim, evidence, reasoning) writing, a sentence support is acceptable: "I claim ____. My evidence is ____. This supports my claim because ____." Prior knowledge activation is also allowed, for instance "Remember when we figured out [prior concept]? How might that help explain what you're seeing now?"

*Can the Below tier get easier numbers?*
By default, numbers, data sets and material quantities match across tiers. Rule R6 allows changing them for Below only when the investigative structure is fully preserved.

*How does the lesson handle students' existing ideas?*
Two required elements address them. A sensemaking conflict prompt, embedded in the Investigation or CER task, brings out the tension between prior conception and observation explicitly. Per-level misconception notes tell the teacher which science misconceptions are common at each level, what conferring move to use and what signals a small group. Those notes form an inline callout in each tiered activity block, with a maximum of 2 sentences per level.